**Configure API Integration: enabling SCIM for Claude in Okta**

"Configure API Integration," on the Provisioning tab of the Okta app for Claude, starts the setup of SCIM provisioning, in which Okta automatically provisions assigned people. SCIM is available on Enterprise plans and eligible Console organizations only.

1. Click "Configure API Integration."
2. Check Enable API integration and enter the SCIM Base URL and API Token from the WorkOS setup flow in Claude's Identity and access settings.
3. Click "Test API credentials," then save.
4. Under To App, enable Create Users, Update User Attributes, and Deactivate Users.